**Per-request checking of workload authorization grants**

Per-request checking means that an authorization server runs every check on each workload authorization grant that it receives from a self-hosted Claude Managed Agents deployment. That includes confirming the agent can use the MCP server named in `resource` and can have the requested scope. The reason is who controls the values: the deployment's users create the agents, and they choose the MCP server, the scope, and the tenant (`aud_tenant`).